Around 5 hours a day went into answering inbound prospects by hand, frequently on repeated product questions, for the rep who took charge of Anthropic's sales inbox after joining the company. Skills and scheduled tasks in Claude now carry much of that load, preparing personalized customer emails in draft form that still need his review and customization before they go out. The rep is John Albert of Anthropic's business development team, who gave the figure in an article dated August 7, 2026.